# Explaining a Metric Change with Claude Cowork

Product teams face the same three questions whenever a number shifts: what moved, why it moved, and which shipped change caused it. Claude Academy's use case "Metrics deep-dive to narrative" is a 10-minute Claude Cowork workflow built around those questions. Its output is a narrative, meaning a written "what happened and why" account, supported by charts.

The third question needs its own step. A chart that went down shows only that something changed. When Claude compares the change with the changelog and with Linear over the same time window, the correlation becomes a causal hypothesis that the team can act on.

## The Product Management plugin

A plugin supplies skills, which are invoked with slash commands and serve as starting points. The Product Management plugin for Claude Cowork is meant for writing feature specs, planning roadmaps, synthesizing user research, keeping stakeholders updated and staying ahead of the competitive landscape. Two of its skills are relevant here:

| Skill | What it does |
|---|---|
| `/metrics-review` | Reviews and analyzes product metrics, with trend analysis and actionable insights |
| `/stakeholder-update` | Generates a stakeholder update tailored to audience and cadence |

`/metrics-review` matches the workflow closely, because it is already structured to find the anomaly, segment the data down to the driver (the segment that explains most of the move), and write the story.

The plugin is optional for this workflow. Where an admin manages plugins and has not yet made Product Management available, a user can skip it and ask Claude for the narrative with a plain prompt, which works without the plugin.